When troubleshooting spawn requests in a Claude Code self-hosted environment (a public beta for Team and Enterprise plans), you can have the orchestrator save debug files to disk for every request. Point it at a directory with `--debug-dir`, a flag that has no default path. Leave it out of production deployments, because it exists purely as a debugging aid for the process that spawns on-demand runners.

```bash
claude self-hosted-runner orchestrator --hooks-dir ./hooks --debug-dir /tmp/orchestrator-debug
```